Generating a branded safety report or drafting a site escalation can be set up as a repeatable workflow that any team member triggers in seconds, according to Mark Richards, CEO of Presien. The mechanism is Skills: Presien hands customers pre-built ones along with starter instructions, and customers load them into a Claude Project linked to Presien's MCP server. Responses reflect the customer's own fleet, sites and risk thresholds, and those on Presien's /loop platform receive ready-made agents as well.